**Cost levers compared by what they do to the clock**

Three Claude API cost levers reduce spend but treat response time very differently. Effort, set through `output_config.effort` on models that expose it, scales thinking and tool-call depth. The figures below come from Anthropic's published runs; they are directional and shift with each model release.

| Lever | Effect on cost | Effect on time | Effect on quality |
|---|---|---|---|
| Lower effort (research and knowledge work) | `low` took a third to a half off cost per task; `medium` cost noticeably less than `high` | Faster | `low` lost a few points; `medium` equaled `high` |
| Low first, failures retried higher (coding) | A little over half the cost of the higher setting everywhere, failed cheap attempts counted | Doubled wall-clock on tasks that fail first | Pass rate held or slightly better |
| Show the elapsed time | Lower per task | Finished sooner | Small score loss |

**Lower effort** is simple where the data supports it. In the research runs, `high` produced no measurable gain over `medium`.

**Retrying failures** needs something that can identify a failure: tests, a checker or a validator. Add that checker's cost to the total. Adopt the pattern for the money it saves, because the pass-rate gain is slight. A user waiting on a failed task waits through two attempts.

**Showing the clock** suits work where wall-clock time matters. Tell Claude that time is important and append the elapsed time as a new message placed after the newest user message. On models that accept a mid-conversation system message, use one. Never rewrite `system` to update the time. The score loss makes this a tradeoff that needs validating on your eval.